**`enabledPlugins` and `extraKnownMarketplaces` from `--add-dir` directories**

`enabledPlugins` and `extraKnownMarketplaces` became readable from additional directories in Claude Code 2.1.45, released February 17, 2026. The additional directories in question are those passed with the `--add-dir` flag. With that version, Claude Code supported picking up both values from a directory added this way.